`Previous session is unavailable — run /remote-control to start a new one` is a message from Remote Control, the Claude Code feature that connects claude.ai/code or the Claude mobile app to a session running on your own machine. It reports that Claude Code could not bring back the previous Remote Control session and stopped rather than start a new one by itself. The message can appear after you resume a conversation with `claude --resume` or `claude --continue`, and also after Claude Code reconnects on its own following a disconnect.